The architecture sketch for a financial-research copilot says "Microsoft Foundry, Claude Fable 5.1, cheap retries after refusals." Before approving it, the reviewer asks which Foundry hosting the team means, since analysts' sessions cache large filings and retries could be expensive.

The answer decides whether the plan works. Cheap retries come from fallback credit, a beta Messages API feature: the retry sends the refusal's `fallback_credit_token`, and the already-cached part is billed at the read price. Its model coverage is narrower on Microsoft Foundry (hosted on Azure), which lists Claude Opus 5.5, Claude Opus 5, Claude Sonnet 5.6 and Claude Sonnet 5.5, with no Claude Fable model, no Claude Mythos model and no Claude Opus 5.6.

Microsoft Foundry (hosted on Anthropic) lists those four plus Claude Fable 5.2, 5.1 and 5, Claude Mythos 5.2 and 5.1, and Claude Opus 5.6. The sketch's Claude Fable 5.1 appears only on the Anthropic-hosted list.